At a manufacturing plant, network engineer Ingrid manages a segment where outbound traffic is blocked unless a destination is listed. She needs to know the smallest set of places Claude Desktop will call.

The Locked down security profile for Claude Desktop on third-party (3P) is the example configuration for air-gapped or maximally restricted environments. Under it, the app's own traffic goes only to these destinations:

- the organization's inference endpoint and OTLP collector
- `downloads.claude.ai`, for the VM bundle and Claude CLI binary at session start, unless the offline installer is deployed
- GitHub and a repository's `origin`, for Code sessions

Ingrid can drop the `downloads.claude.ai` entry for those downloads by deploying the offline installer. She should also expect that Claude's virtual machine still checks for its own updates directly. On Windows, certificate revocation checks to DigiCert and Windows Error Reporting uploads to Microsoft can also occur.